**Q: If raw recording isn't available to my Zoom Linux bot, I assume there's nothing left to try and it should just quit?**

There is a fallback. The Zoom plugin's Meeting SDK Linux guide, in Anthropic's knowledge-work-plugins repository, uses runtime capability detection and tries local recording when `CanStartRawRecording()` does not return `SDKERR_SUCCESS`. The fallback has its own check: the bot calls `StartRecording(time, path)` only if `CanStartRecording(true)` returns `SDKERR_SUCCESS`.

```cpp
SDKError canRecord = record_ctrl->CanStartRawRecording();
if (canRecord != SDKERR_SUCCESS) {
    // Fallback: Try local recording
    if (record_ctrl->CanStartRecording(true) == SDKERR_SUCCESS) {
        record_ctrl->StartRecording(time, path);
    }
}
```

In this code, `record_ctrl` is the meeting's recording controller, obtained from `GetMeetingRecordingController()` on the meeting service.